**Q: The signature on a Managed Agents grant checks out, but the request has no `scope`. Should I fail it? Anything to check on `resource`?**

A missing `scope` is a normal case. Anthropic might omit that parameter when it sends a workload authorization grant, the beta JWT that identifies an agent in Claude Managed Agents. When it is absent, check that the caller is allowed your default scope. When it is present, for example `tickets:read`, check that the caller is allowed the scopes it lists.

The `resource` parameter needs its own check. It must identify an MCP server that this particular customer is permitted to use. A valid signature doesn't replace either check, since all verification checks have to run before you issue a token.